An old or very large `CLAUDE.md` file consumes Claude Code's context and can push answers in a direction you didn't intend, and MCP tool definitions can do the same. Token usage by MCP tools appears in the output of `/context`. Memory files that have grown too big, along with extensions that go unused, are flagged by the `/doctor` checkup inside Claude Code.